A `next_page` value from Anthropic's beta Safety Cases API, part of the Compliance API, is valid only inside the list result that produced it. It's meant to be sent as `page` to continue that same list. If the request's filters or order differ, the API refuses the value with a 400 error. A polling job therefore shouldn't save `next_page` for its next run. What carries over between runs of a Safety Case poller is the largest `updated_at` read, sent as `updated_at[gte]`.